Screenwriters using a scene-drafting app waited minutes and got an "empty response" log entry, although the model had clearly been writing. The code looked only at `content`.

In Resumable Messages (beta header `resumption-2026-10-08`), `content` holds complete blocks only. If the last response of a turn stops inside a block, that block is left out, and `content` can be empty. The unfinished output is still reachable in `incomplete_content`, as in this fragment of a response:

```json
"content": [],
"incomplete_content": [{ "type": "incomplete_text", "text": "INT. HARB", "citations": null }]
```

A streaming client can read the same output from the stream events of that block. The app may show this text to the writer, unless the stop is a `refusal`. Items from `incomplete_content` are informational and don't go back into `messages`.